**When a calendar is about to run out, how does the social-content-engine skill suggest what to post next? I'm new to this and wouldn't know what to pick.**

It looks at what drew a response and offers more of it. The worked example for this skill, part of Anthropic's small-business plugin in the knowledge-work-plugins repository, shows a follow-up run for a made-up HVAC company. Claude notes that the Kirby Street before-and-after, a post on the calendar's "Proof" theme showing an install job, got the most comments "by a distance." It then asks the owner: "Want me to extend from Jul 30 with more of the proof posts, same two a week?" Jul 30 is where the content gap starts, and two a week is the cadence the owner chose originally. The extension is put as a question for the owner to answer.